Traffic, the eligibility mark, and the user profile are the three things a platform can act on once it stops serving a customer with Anthropic's Enterprise Frontier Safeguards (EFS). Traffic gets moved, the mark gets removed, or the profile gets deleted. Two of these leave visible signs. After the mark is removed, `programs.efs` on the user profile reading `null` is expected. After a deletion, retrieving the profile named in a status change event returns a 404 error. Together the three actions are called offboarding, or ending EFS for a customer.